# Recipe: find the Slack channels that a sensitive Claude Tag Bundle reaches

Locating access to a sensitive system is one of the common reasons to audit Claude Tag, alongside explaining Claude's behavior in one channel and reporting configuration everywhere. This recipe uses the Python SDK and the Claude Tag API, a beta for Claude Enterprise organizations only.

**Ingredients.** You need an Enterprise Admin API key in `ANTHROPIC_API_KEY` and the `capp_` ID of the Bundle. A Bundle is a named set of access, such as connectors and repositories.

**Step 1. List the targets.** Targets are the Bundle's attachments to channels and workspaces. Iterating over the result fetches further pages as needed.

```python
import anthropic

client = anthropic.Anthropic()

targets = client.beta.organization.claude_tag.bundles.targets.list(
    "capp_011CZkZjLP1cWxj5EtMmdgbq"
)

for target in targets:
    print(f"{target.id}: {target.type}")
```

**Step 2. Sort by type.** Each printed ID starts with `btgt_` and identifies the attachment itself.

- A `slack_channel` target names one channel by its `slch_` ID in `slack_channel_id`.
- A `slack_workspace` target names a workspace by its `slws_` ID in `slack_workspace_id`, and it covers that workspace's channels too.

**Step 3. Expand and translate.** Add the channels of every targeted workspace to the channels targeted directly. The `slch_` and `slws_` IDs belong to the Claude Tag API. Slack's own IDs are in the `slack` object of a channel response, for example `workspace_id` `T01ABCD2EFG` and `channel_id` `C05HJKL6MNP`.

**Step 4. Check claude.ai.** Targets show only channels and workspaces, so a Bundle attached to your Slack defaults or by a rule that covers many channels won't appear here.